**Troubleshooting a manual Docker Compose install of MCP tunnels**

These entries cover MCP tunnels on Claude Platform (research preview) installed without programmatic access. The stack consists of `cloudflared`, which forwards incoming requests, and `mcp-proxy`, which routes them to your MCP servers.

**Every request returns a 503.** Check the cloudflared command for the `--url` flag. The manual flow pushes no ingress rules, so cloudflared has nowhere to send traffic unless the command reads as follows:

```yaml
command: tunnel --no-autoupdate run --url http://localhost:8080
```

Confirm too that `TUNNEL_TOKEN` is listed under the service's `environment` and exported on the host.

**cloudflared cannot reach the proxy at `localhost:8080`.** Look for `network_mode: "service:mcp-proxy"` on the `cloudflared` service. That setting makes the container share the proxy's network namespace, which is how the localhost address arrives at the proxy.

**The proxy cannot open its private key.** The container runs as UID 65532 rather than root, and `data/tls.key` belongs to the host user. Grant world-read permission:

```bash
chmod 644 data/tls.key
```

**The tunnel still shows a Needs certificate badge.** No certificate has been registered yet. On the tunnel detail page in the Claude Console, go to **Certificates**, click **Add certificate**, and either upload `data/ca.crt` with **Choose file** or paste the output of `cat data/ca.crt`. Accepted extensions are `.pem`, `.crt` and `.cer`.

**The inner TLS handshake needs checking.** The proxy speaks plain WebSocket on `:8080`, and the TLS handshake runs inside that stream. Anthropic verifies it against the certificate authority you registered in the Console, so make sure `data/tls.crt` was signed by that one.